Question from a developer reading two tutorials: one Java example for Claude tool use calls `.input(MyInput.class)`, another calls `._input().convert(MyInput.class)`. Is one of them a typo?

Both are valid, on different classes. The Anthropic Java SDK has a beta and a non-beta version of the block that carries a tool call, and they expose its arguments differently:

```java
// BetaToolUseBlock (beta)
betaBlock.input(MyInput.class)

// ToolUseBlock (non-beta)
block._input().convert(MyInput.class)
```

`BetaToolUseBlock` belongs with `client.beta().messages()` and has the typed `.input(MyInput.class)` method. `ToolUseBlock` belongs with `client.messages()` and has no `.input()` at all, so you go through `._input()` and `.convert(...)`. For that conversion, `MyInput` has to be a record or carry `@JsonProperty` on its fields. Check which client path each tutorial uses and follow the one that matches yours.